**Connecting a prepared sandbox setup to a running agent**

A developer of an invoice-reconciliation tool has defined an agent and has configured the sandbox it should work in. He is now stuck on how to make a run use that configuration, and he wonders whether the whole setup must be sent again each time.

Claude Managed Agents (beta) needs only a reference. The sandbox configuration is stored as an environment, and it is attached at the moment a session is created. He passes the environment's ID, as a string, in `environment_id`. With the Python SDK, where `agent` and `environment` are the objects he created earlier:

```python
session = client.beta.sessions.create(
    agent=agent.id,
    environment_id=environment.id,
)
```

Next month's reconciliation run can pass the same ID. The environment is created once, and each session that references it gets its own isolated sandbox.